Architects using a drawing-review tool often cut in mid-job to correct the agent, for example to skip the plumbing sheets. The tool halts the agent, sees the session go quiet, and marks the review as complete by mistake.

The tool runs on Claude Managed Agents (beta) with dynamic workflows, where the agent starts workflow runs that execute many agents in the background. Sending `user.interrupt` stops the agent's turn and ends no run. An idle that the client's own interrupt caused says nothing about completion.

After an interrupt, the tool should disregard idle events until it has sent its next `user.message` or `user.define_outcome`. Only a `session.status_idle` that comes after one of those counts. Even then, the review is done only if every run it saw created has sent `workflow_run.status_ended` and the later idle has `stop_reason` `end_turn`. A flag set on interrupt and cleared on the next send is enough to track this.